**My single-comment moderation call to Claude runs fine with `max_tokens=200`. I assume I can keep that when I put many comments in one prompt?**

You might need to raise it. The `max_tokens` parameter limits the length of the response, and a batch reply can be longer because it lists an ID, categories and an explanation for every violating message. Anthropic's Python examples show the difference: the single-message function `moderate_message_with_definitions` uses 200, while the batch version uses 2048, both on `claude-haiku-4-5-20251001`:

```python
response = client.messages.create(
    model="claude-haiku-4-5-20251001",
    max_tokens=2048,
    messages=[{"role": "user", "content": assessment_prompt}],
)
```

Here `assessment_prompt` holds the batch of comments and the instructions. There is a ceiling, since each model has a maximum number of tokens it can output, so check that figure for your chosen model when sizing batches.